A support ticket mentions a Skill called `querying-pipeline-data`, and the admin handling it has three questions: what workflow is it for, which team or person maintains it, and which version is deployed right now? An enterprise running Agent Skills should be able to answer from a catalog it keeps itself, with purpose, owner and version recorded for each Skill. That catalog is the internal registry.